**Q: When I ask Anthropic's style of Claude Tag data bot a question, it runs the query with my own warehouse permissions, doesn't it?**

No. In the analytics deployment Anthropic described in August 2026, Claude Tag queries the data warehouse as a service account, not as the human who asked. Anthropic's data team considers that the right design, since it avoids every Slack user needing direct warehouse credentials. The consequence is that everyone who can mention the bot has the bot's data access. There is no per-user row-level security, so anyone in the channel can ask about whatever the service account can read. The team recommends permissioning the account deliberately, warning that this is easy to get wrong and hard to undo.